**How to initialise an IP portfolio register with /ip-legal:portfolio**

The `/ip-legal:portfolio` skill, part of the IP Counsel plugin (`ip-legal`) in Anthropic's claude-for-legal repository, builds its register of IP assets through Mode 1, called Initialise. This mode runs when no register exists yet, or when you pass `--rebuild`. It has three steps.

**Step 1: determine where the data comes from.** The skill has Claude read `~/.claude/plugins/config/claude-for-legal/ip-legal/CLAUDE.md` and then take one of three routes.

- If an IP management system such as Anaqua or CPA Global is connected, Claude pulls the portfolio through that integration. That system is authoritative, so the register mirrors it and introduces no deadline that the system lacks.
- If there is no such system but you have a spreadsheet or export, Claude asks you to share it, imports what is there, and marks any asset without a registration or grant date as `unknown` for deadline computation.
- If you have nothing to share, Claude goes through the assets with you interactively, asking for type, jurisdiction, number, key dates and owner.

**Step 2: compute deadlines.** For each asset, only the two or three nearest upcoming items go into the `next_deadlines` list. Distant items, such as 10-year renewals decades away, are calculated on demand when a report runs instead of being stored speculatively.

**Step 3: write the register.** Claude generates `portfolio.yaml` and shows a summary of asset counts by type, deadlines computed, agent-managed assets to confirm with foreign associates, and unknown assets whose key dates need filling in before you rely on reports. The summary ends by directing you to the next command:

```
/ip-legal:portfolio --report
```